**First thing to suspect when a thinking block is missing**

Several causes can leave a Claude API response with no thinking block, and the likeliest is that Claude had no need to think. When a request can be answered directly, Claude goes straight to the answer. This behavior comes from adaptive thinking. If the skipped requests really called for more reasoning, increase effort. Code should still handle responses that have no block, since even the highest effort level does not guarantee one.